**How do I keep a repeated Zoom webhook from updating my meeting record twice?**

Apply an idempotency key, meaning a key that lets your processor recognize work it has already done. This is one of the event processing rules in the "Meeting + Webhooks + OAuth Refresh Orchestration" guide, a `general` skill reference in the partner-built Zoom plugin in anthropics/knowledge-work-plugins. The guide gives the purpose as avoiding duplicate state updates. In its minimal flow, the app persists the meeting together with an idempotency key right after `POST /v2/users/{userId}/meetings`. Webhooks are then verified and enqueued, and a component called `ProjectionWorker` applies the events to meeting state.